The prompt of a Claude-powered real-estate listing writer says to keep each listing to three sentences. The scoring rubric, written months earlier, awards a pass only when every room is described. Tidy three-sentence listings keep failing, and the developer is tempted to loosen the prompt until the scores rise.

In the Claude API hill-climbing workflow (`/claude-api hillclimb`), this is a "grader disagreement", one of the root-cause buckets used when the loop stalls. It covers two situations: the output looks correct to the person reading it but the grader marks it wrong, or the prompt and the rubric ask for different things. The remedy is to fix the grader instead of running another content round. After the fix, every variant is re-graded in place from its stored outputs. Before the old grades are overwritten, they are compared with the new ones to see how many cases moved and whether the variant ranking changed.